The doc-extract skill in the Claude for Healthcare plugin keeps partial function when its `bun install` setup, which pulls the liteparse extractor, has not been run. PDFs still work in that state through a `pdftotext -layout` fallback, on the condition that poppler is installed. The fallback covers PDFs only; other binary formats require liteparse.